Lena is a junior engineer on a coaching app built in React. Testers say the meeting page uses more and more memory, and she notices her setup code runs again each time the component renders.

She had called `ZoomMtgEmbedded.createClient()` from the Zoom Meeting SDK Web directly in the component body. That creates a new client on every render, which leads to multiple SDK instances and memory leaks. The troubleshooting guide in the partner-built Zoom plugin fixes it by holding the client in a `useRef` and creating it inside `useEffect` with an empty dependency array, only when the ref is still empty.

```javascript
function App() {
  const clientRef = useRef<typeof client | null>(null);
  
  useEffect(() => {
    if (!clientRef.current) {
      clientRef.current = ZoomMtgEmbedded.createClient();
    }
  }, []);
}
```